`bedrock`, `aws`, `vertex`, `google-cloud` and `foundry` are the five Cargo features that enable cloud platform clients in the Anthropic Rust SDK (beta). Together they unlock six modules under `anthropic::platforms`:

| Feature | Module | Platform |
| --- | --- | --- |
| `bedrock` | `bedrock_mantle` | Amazon Bedrock (`bedrock-mantle`) |
| `bedrock` | `bedrock` | Amazon Bedrock (`bedrock-runtime`) |
| `aws` | `aws` | Claude Platform on AWS |
| `vertex` | `vertex` | Claude Models on Google Cloud (Google managed) |
| `google-cloud` | `google_cloud` | Claude Models on Google Cloud (Anthropic managed) |
| `foundry` | `foundry` | Microsoft Foundry |

Only `bedrock` covers two modules.